A help-desk bot has a hand-written loop that calls the Claude API. To tidy things up, it deletes old messages and rebuilds assistant replies from their text alone. The owner wants to adopt Claude Fable 5.2.

On Claude Fable 5.2 and Claude Mythos 5.2, a request gets a 400 error if it fails the prefix check, which tests whether anything before a thinking block has changed. Code that assembles its own requests must follow these habits:

- Hold `system` and `tools` constant for the entire conversation.
- Treat `messages` as append-only, never altering, reordering, or deleting an earlier message.
- Return each assistant turn exactly as the API gave it, with all blocks in their original order.

The bot breaks the second and third habits. Code that doesn't meet these conditions should be tested before the switch, so the owner runs real conversations against `claude-fable-5-2` first.